Halfway through planning a garden redesign, a landscaping app's customer uploads soil test results. The app's PHP backend handles this by throwing away the running agent conversation and starting another with the new file included.

Claude Managed Agents, under `$client->beta` in the Claude PHP SDK, makes the restart unnecessary. A session, the agent's running conversation, accepts extra files while it is open. Upload the file first, then attach it as a session resource:

```php
use Anthropic\Core\FileParam;

$file = $client->files->upload(
    file: FileParam::fromResource(fopen('soil.csv', 'r'), contentType: 'text/csv'),
);

$resource = $client->beta->sessions->resources->add(
    $session->id,
    type: 'file',
    fileID: $file->id,
);
echo "{$resource->id}\n"; // "sesrsc_01ABC..."
```

The session ID comes first, followed by the named `type:` and `fileID:` arguments. What comes back is a resource with its own ID, which starts with `sesrsc_`. That ID is the one to use if the file is detached later.